Chen handles packaging for a line of dash cameras that contain compiled GPLv3 software. He would rather print a promise on a leaflet than put a disc of code in every carton.

Section 6(b) of the GNU General Public License v3.0 allows object code in a physical product to be accompanied by a written offer. The offer must be valid for at least three years and for as long as spare parts or customer support are offered for that product model. It must extend to anyone who possesses the object code.

The offer gives one of two things. The first is the Corresponding Source (the code needed to generate, install, run and modify the software) on a durable physical medium, for no more than the reasonable cost of physically conveying it. The second is access to copy it from a network server at no charge. `THIRD_PARTY_NOTICES.md` in anthropics/skills reproduces GPLv3 for FFmpeg 7.0.2.